**Q: We have one week to decide whether to swap Claude models. Where should most of that time go?**

Put it into the evaluation set. Building benchmark tests specific to your use case is the first step in deciding whether to upgrade or change Claude models, and a good evaluation set is the most important part of the whole process.

Once it exists, three steps remain:

1. Run the candidate models on your application's actual prompts and data.
2. Compare them on accuracy of responses, response quality, and how they handle edge cases.
3. Weigh the performance differences against the cost differences.

Make sure the benchmark includes edge cases from your application, since those are one of the three points of comparison.